`@Claude` does not take on work in a Slack workspace that no Claude organization has paired, now that the earlier Claude in Slack app is retired. Whether people mention it or message it, they get a reply that the workspace isn't set up for Claude Tag. An admin pairs a workspace by opening `claude.ai/admin-settings/claude-tag` and running setup.